# How to log in to the MCP Registry by DNS with a key in Azure Key Vault

The official MCP Registry, which is in preview, requires authentication before publishing. DNS authentication relies on a TXT record that carries your public key. This guide uses the Azure CLI and the `mcp-publisher` CLI, with the signing key held in Azure Key Vault.

**1. Create the key.** From your server project directory, sign in, select a subscription, and create a resource group, a vault and an ECDSA P-384 signing key.

```bash
MY_DOMAIN="example.com"
MY_SUBSCRIPTION="subscription name or ID"
MY_RESOURCE_GROUP="MyResourceGroup"
MY_KEY_VAULT="MyKeyVault"
MY_KEY_NAME="MyKey"

az login
az account set --subscription "${MY_SUBSCRIPTION}"
az group create --location westus --resource-group "${MY_RESOURCE_GROUP}"
az keyvault create --name "${MY_KEY_VAULT}" --location westus --resource-group "${MY_RESOURCE_GROUP}"
az keyvault key create --name "${MY_KEY_NAME}" --vault-name "${MY_KEY_VAULT}" --curve P-384
```

These five commands also serve as the preparation for HTTP authentication with Azure Key Vault.

**2. Reveal the public key.** Attempt a login before any record exists.

```bash
mcp-publisher login dns azure-key-vault --domain="${MY_DOMAIN}" --vault "${MY_KEY_VAULT}" --key "${MY_KEY_NAME}"
```

The output contains an "Expected proof record" in this form, which you copy:

```text
${MY_DOMAIN}. IN TXT "v=MCPv1; k=ecdsap384; p=${PUBLIC_KEY}"
```

**3. Publish the record.** Add it in your DNS provider's control panel. It belongs on the apex of the domain, meaning `example.com` itself. A record under a selector such as `_mcp-auth.example.com` is not seen by the registry, and authentication then fails with a generic signature error.

**4. Wait, then log in.** Propagation may take several minutes. After the TXT record has propagated, run the command from step 2 again, unchanged, and this time it logs you in.